**Can Claude's code execution sandbox remember files between API calls?**

*I had Claude build a cleaned CSV with the code execution tool on the Claude API. In my next request I want it to chart that same file. Do I have to start over every time?*

No. The code execution tool runs inside a sandboxed container, and you can reuse that container across requests to keep its state. Extract `container.id` from the first response and pass it to your subsequent requests.

Reuse preserves files, so the CSV from your first request is still there for the charting step. Python variables carry over too when you use programmatic tool calling, the feature in which Claude writes a script that invokes your tools from inside the container. Containers persist for 30 days.